# Design note: the model-free half of the Claude Cookbook content moderation pipeline

The Claude Cookbook guide to content policy enforcement uses Claude to compile policy into rules and to extract typed fields from content, but the verdict comes from ordinary Python code in `engine.py`. That file is about 200 lines long. Its engine takes rules, fields and context and returns a result without calling a model or performing I/O. Being a pure function, it can be unit-tested by a compliance team, and identical content always receives the identical verdict.

**What goes in.** Every rule has an `id`, a `policy_ref` and `policy_text` that tie it to the written clause, an `action`, a `when` condition and, optionally, a `scope`. Two actions exist: `block` means reject and `flag` means human review. The engine reads the action with `rule.get("action", "flag")`, so a rule that omits it is treated as a flag.

**How the decision is chosen.** `evaluate(rules, fields, context=None)` evaluates each rule and then applies a fixed precedence:

```python
results = [evaluate_rule(r, fields, context) for r in rules]
fired = [r for r in results if r.outcome == "fired"]
unknown = [r for r in results if r.outcome == "unknown"]
if any(r.action == "block" for r in fired): decision = "block"
elif fired: decision = "flag"
elif unknown: decision = "needs_review"
else: decision = "approve"
```

One fired blocking rule outranks everything else. An unknown rule, meaning one whose condition could not be determined, only decides the result when nothing has fired. Content is approved when no rule fired and none was unknown.

**What else lives in the file.** `engine.py` also holds `validate_document`, the static checker that the policy compiler's repair loop uses on its output. Both functions come from the same import:

```python
from engine import evaluate, validate_document
```